**Union types in the Go SDK for Claude Managed Agents**

Several request fields of Claude Managed Agents, which the Anthropic Go SDK (`github.com/anthropics/anthropic-sdk-go/v2`) exposes under `client.Beta`, are union structs. The caller picks a variant by filling in a field whose name starts with `Of`.

Creating a session shows the pattern three times. A session runs an agent that already exists, so `Agent` carries that agent's ID in the `OfString` variant, while `EnvironmentID` is a plain field. Async tools are switched on through `OfEnabled`, which takes an empty struct. An uploaded file is mounted through the `OfFile` variant of a resource, with its file ID and a mount path.

```go
session, err := client.Beta.Sessions.New(ctx, anthropic.BetaSessionNewParams{
    Agent:         anthropic.BetaSessionNewParamsAgentUnion{OfString: anthropic.String(agent.ID)},
    EnvironmentID: environment.ID,
    AsyncTools: anthropic.BetaManagedAgentsSessionAsyncToolsParamsUnion{
        OfEnabled: &anthropic.BetaManagedAgentsSessionAsyncToolsEnabledParams{},
    },
    Resources: []anthropic.BetaSessionNewParamsResourceUnion{{
        OfFile: &anthropic.BetaManagedAgentsFileResourceParams{
            FileID:    file.ID,
            MountPath: anthropic.String("/data.csv"),
        },
    }},
})
```

Returning the output of a custom tool, meaning a tool that the application runs itself, nests one union inside another. The outer one selects the kind of event, `OfUserCustomToolResult`. The inner one selects the kind of content block, `OfText` for text.

```go
_, err = client.Beta.Sessions.Events.Send(ctx, session.ID, anthropic.BetaSessionEventSendParams{
    Events: []anthropic.BetaManagedAgentsEventParamsUnion{{
        OfUserCustomToolResult: &anthropic.BetaManagedAgentsUserCustomToolResultEventParams{
            CustomToolUseID: "sevt_abc123",
            Content: []anthropic.BetaManagedAgentsUserCustomToolResultEventParamsContentUnion{{
                OfText: &anthropic.BetaManagedAgentsTextBlockParam{Text: "All 42 tests passed."},
            }},
        },
    }},
})
```

Both `Events` and `Content` are slices, which explains the doubled braces. This `Send` is valid only after the application has read `evaluated_permission` on the call: an `ask` needs confirmation before the tool runs, and a `deny` gets neither execution nor a reply.